Rosa works in platform finance and cannot tell which cloud services are behind most of the bill. The resources are defined in Terraform, and she wants a readable map of them.

Anthropic's June 18, 2026 announcement of artifacts, the live, shareable pages built by Claude Code, suggests one for FinOps and platform finance: cloud resources and cost drivers mapped from infrastructure-as-code. Its sample prompt reads:

```
Map our cloud resources from the Terraform into an artifact, grouped by service, with the big cost drivers.
```

Anthropic offers ideas for neighboring roles too. Legal and open source staff can request a license audit of every third-party dependency, flagging copyleft, straight from the repo. Privacy staff can request a data-flow map of where personal data is collected, stored and logged across the code. Security staff can request findings linked to the exact line, so the fix is unambiguous.